A customer-managed encryption key (CMEK) is a key from an organization's own cloud key service that Anthropic uses to encrypt certain data that Claude stores at rest. Attaching one can have a side effect: it can turn on a second feature, Access Transparency. The scope of that change can be the whole organization or a single workspace.